A video editor's Mac is nearly full of footage, with about 12 GB free. After his studio installs Claude Desktop on third-party (3P), the standard app plus a managed configuration for third-party inference, the app won't fetch the component it uses for working on his files. He has a large external drive plugged in and wonders why that doesn't help.

The component is the virtual machine that Claude Desktop runs on the device for tasks. With less than about 16 GB free, the app can refuse to download it. The free space has to be on the drive that holds the application-data directory, so room on a different drive doesn't count. The recommended free disk space is 20 GB or more on macOS and Windows, and 25 GB or more on Linux (beta). Moving footage to the external drive until 20 GB is free meets the recommendation.